**Refusing every Bash tool call with a Claude Code mod**

A project may want each call that Claude makes to the Bash tool refused, with a message pointing Claude to the file tools. A mod does this with a hook, an event handler, registered for `tool.call` and limited to `{ tool: 'Bash' }`. The command stays unexecuted because the hook returns without passing the event on through `next`. The message that Claude gets to read goes in the returned object's `deny` field. In JavaScript:

```javascript
on('tool.call', { tool: 'Bash' }, async () => {
  return { deny: 'Bash is turned off in this project. Use the file tools.' }
})
```